The data team at a crop-forecasting startup wants a diagram of every place where Claude in Slack can use their satellite imagery connector. That connector sits in a Claude Tag Bundle, a named set of access such as connectors and repositories.

The Claude Tag API (beta, Claude Enterprise organizations only) draws part of the diagram. In Python, `client.beta.organization.claude_tag.bundles.targets.list()` takes the Bundle's ID and returns its targets, each of type `slack_channel` or `slack_workspace`. A workspace target also covers that workspace's channels.

Bundles can be attached elsewhere too: to the organization's Slack defaults, which are the organization-wide values set in claude.ai, or to a rule that covers many channels. Neither appears among the targets. To finish the diagram, someone has to open claude.ai, find any attachment that isn't a channel or workspace, and add it alongside the API results.